**We want a read-only dashboard showing our Claude organization webhook endpoints. What's the lowest role that works, and could that account change anything?**

The `developer` role is enough. For organization webhooks, in beta on the Claude API, an account with `developer` or `admin` can list endpoints and get a single endpoint. A `developer` account can't alter them: creating, updating and deleting endpoints, and replacing a signing secret, all require `admin`.

These role rules apply when you authenticate with a personal key or service account key scoped to the organization, or with an eligible `org:admin` access token. A token scoped to a workspace other than the organization's default one isn't eligible and can make no such request. An Admin API key can make every request, writes included, so a `developer` account's key suits your dashboard better.